# One place to send requests, one place to word errors

An MCP (Model Context Protocol) server often has many tools that talk to the same web API. Anthropic's Python MCP Server Implementation Guide, a reference file of the mcp-builder skill in anthropics/skills, says to extract common functionality into reusable functions. It gives two helpers of this kind.

The first, `async def _make_api_request(endpoint: str, method: str = "GET", **kwargs) -> dict`, serves all API calls. It opens an `httpx.AsyncClient()`, sends `client.request` to `f"{API_BASE_URL}/{endpoint}"` with `timeout=30.0`, runs `response.raise_for_status()` and returns `response.json()`.

The second turns exceptions into text. The guide asks for clear, actionable error messages, and this function keeps their format consistent across all tools:

```python
def _handle_api_error(e: Exception) -> str:
    '''Consistent error formatting across all tools.'''
    if isinstance(e, httpx.HTTPStatusError):
        if e.response.status_code == 404:
            return "Error: Resource not found. Please check the ID is correct."
        elif e.response.status_code == 403:
            return "Error: Permission denied. You don't have access to this resource."
        elif e.response.status_code == 429:
            return "Error: Rate limit exceeded. Please wait before making more requests."
        return f"Error: API request failed with status {e.response.status_code}"
    elif isinstance(e, httpx.TimeoutException):
        return "Error: Request timed out. Please try again."
    return f"Error: Unexpected error occurred: {type(e).__name__}"
```

Every branch returns a string that begins with "Error:". The function sorts exceptions into three groups. An `httpx.HTTPStatusError` gets tailored wording for 404, 403 and 429, and any other status gets a generic message that ends with the code. An `httpx.TimeoutException` produces a message that asks the caller to try again. Anything else reaches the final line, which reports the exception's type name through `type(e).__name__`. Several of the messages name a next step, such as checking the ID after a 404 or waiting after a 429.